**Does /draft-response have a rule for "I" versus "we"? What other wording habits does it follow?**

It does. The `/draft-response` skill in Anthropic's customer-support plugin uses "I" for personal commitments and "we" for team commitments. Its writing style rules also ask for active voice, preferring "We'll investigate" to "This will be investigated". When an action is assigned, the draft names a specific person, as in the skill's example "Sarah from our engineering team will...". The vocabulary should be the customer's own terminology rather than the company's internal jargon. Long responses are to be broken up with headers or bullet points.